Dmitri works in procurement and keeps notes on the company's AI suppliers. A lawyer tells him that his notes will shape how a new regulation gets assessed, and he asks what else goes into the picture of how things stand today.

The reg-gap-analysis skill in the ai-governance-legal plugin (Anthropic's claude-for-legal repository) loads the current state from five headings in the practice profile at `~/.claude/plugins/config/claude-for-legal/ai-governance-legal/CLAUDE.md`:

- `## Regulatory footprint`: what already applies.
- `## Use case registry`: what AI the company actually runs, and under what conditions.
- `## AI policy commitments`: what it has publicly or contractually committed to.
- `## Vendor AI governance`: what vendor positions are in place.
- `## Impact assessment house style`: what assessment practices exist.

Dmitri's subject falls under the fourth heading. A new regulation's requirements are diffed against this recorded state to find the gaps.